Fourteen of 15 Anthropic forward deployed engineers, asked by Anthropic about their recent deployments, said that work began before the infrastructure the agent needed was in place. One project waited about five months for data access. A different project waited about two months for production MCP servers, which an agent uses to reach business systems. These figures appear in "Don't let infrastructure slow down your agent build," Anthropic's article of December 14, 2026.